Lena has heard that an MCP server can draw interactive screens inside a Claude conversation, and she wants to see one running before she pitches the idea to her product manager. She has written no code for it yet.

This kind of UI is called an MCP App, and an example server in Claude Desktop shows how one looks and behaves. The setup has four steps:

1. Install Claude Desktop and sign in.
2. Go to **Settings > Developer** and click **Edit Config**.
3. Add an example server from the MCP Apps repository to `claude_desktop_config.json`.
4. Save the file and restart the desktop app, which connects the server.

Once it's connected, Lena prompts Claude to use the server. If Claude asks permission to display the app, she clicks **Allow once**, or **Always allow** for a server she trusts.